Malik's nightly job loops over the access sets that Claude uses across a construction firm's Slack channels and refreshes each one's summary. Most requests succeed, but one always comes back as HTTP 400, even though its body looks like all the others.

These access sets are Claude Tag Bundles, named collections of connectors, Plugins, repositories, credentials, and domains. The job calls Update Bundle, `POST /v1/organizations/claude_tag/bundles/{bundle_id}`, in the Claude API's beta Claude Tag organization API. One cause to check is where the Bundle is managed: some Bundles are managed in claude.ai, and an update of one through this endpoint returns 400.

A 400 can have other causes too, so Malik logs the value of `error.details.error_code` from the response body. If the Bundle proves to be one managed in claude.ai, he removes its `capp_` identifier from the job's list.